break-trace, a skill in Anthropic's GL Reconciler plugin (`anthropics/financial-services`), is limited to diagnosis. It traces a reconciliation break between the general ledger and a subledger to its cause and reports on it, but it makes no postings. The skill states the boundary in its closing line: "Only the resolver writes adjustments — this skill diagnoses, it does not post."